**Finding last month's tracker again**

A wedding photographer built a booking tracker with Claude in March. In May he is opening old chats one by one, trying to remember which conversation produced it.

His tracker is an artifact, an output such as a document, deck or dashboard made with Claude, and where it lives depends on his plan. On paid Claude plans, an artifact isn't tied to the conversation that created it. Everything he makes is saved in the Artifacts tab, so he can go there, reopen the tracker, keep editing it and share it with others. The conversation is where the work gets created, and the Artifacts tab is where the outputs live.

On the Free plan, an artifact stays with the conversation that created it, so he would need to return to that original chat.